**Q: As I understand it, a prompt that my Claude Code mod submits always has to wait for the current turn to finish. True?**

That stopped being the only option in Claude Code 2.1.333. Mods, the plugin code that calls Claude Code's `$` APIs, can now pass `wait: false` to `$.prompt.submit`. The prompt then enters the running turn at its next step instead of waiting for the turn to end.

The same release added `consent` to `$.prompt.submit` and added `next.origin.isByPerson`. With these, a prompt that a mod sends in answer to the user's press, typed command or answer counts as a turn that the user started.